**Q: Every Python example I see wraps `ClaudeSDKClient` in `async with`. Is that mandatory? My app's startup and shutdown happen in different places.**

It's optional. `ClaudeSDKClient` in the Python Claude Agent SDK supports two ways of managing its connection. Used as an async context manager, it handles connection setup and teardown for you:

```python
async with ClaudeSDKClient(options=options) as client:
    await client.query("Analyze the auth module")
```

The alternative is manual control: call `connect()` on the client to set up the connection and `disconnect()` to tear it down. That fits a layout like yours, where one `async with` block can't conveniently enclose the client's whole lifetime. With the manual route, making the `disconnect()` call is up to you.